**Can a pasted log be confused with a pending tool result?**

*I'm strict: with async tools on `claude-opus-5-6`, results go only in `tool_result` blocks. So if a user pastes a log into chat, Claude knows that it isn't the build result, correct?*

Not reliably. Outside text can reach Claude in a `user` message on the Messages API, either as a message that your application relays or as a log that a user pastes. While a call is marked `status: "running"` and its real result hasn't arrived, Claude sometimes treats such text as that call's result, even though you send results only in `tool_result` blocks. Anthropic states this for Claude generally, not for a single model version. Don't rely on Claude's reading of that text to hold a risky step back.